**How many core types the Zoom Contact Center iOS SDK has in the Zoom plugin's map**

Four types make up the core of the Zoom Contact Center iOS SDK in the listing given by the partner-built Zoom plugin for Claude. The listing appears in `ios-reference-map.md`, a reference file inside the plugin's contact-center skill in Anthropic's knowledge-work-plugins repository. All four names begin with the prefix `ZoomCC`, and they end in `Interface`, `Context`, `Item` and `CampaignInfo`. Written in full, they are:

```
ZoomCCInterface
ZoomCCContext
ZoomCCItem
ZoomCCCampaignInfo
```